A data engineer at a polling firm downloads the output of a bulk Claude job that classified survey answers. He passes the whole download to a JSON parser, and the parser fails after the first object.

The download is not one JSON document. In the Claude API, `GET /v1/messages/batches/{message_batch_id}/results` streams a Message Batch's results as a `.jsonl` file. Every line is a separate JSON object, and each one holds the result of exactly one request in the batch. The fix is to parse line by line, shown here in plain Python on a saved copy:

```python
import json

with open("results.jsonl") as f:
    for line in f:
        item = json.loads(line)
        print(item["custom_id"], item["result"]["type"])
```

Each parsed line gives him one survey answer's outcome, identified by its `custom_id`.